Noor works the IT help desk at an Enterprise customer. A developer who is signed in with a claude.ai account reports that `/web-setup`, which connects GitHub to Claude Code cloud sessions, is missing, even though an Owner has turned on Quick setup. Noor needs to know what else to check.

Two organization-level cases also hide the command. The first is the `allow_remote_sessions` policy being off. Submitting `/web-setup` then returns `Cloud sessions are disabled by your organization's policy`. Before Claude Code v2.1.268, this case returned `Unknown command: /web-setup`, so on an older version that generic error can still point to the policy.

The second case applies to Enterprise organizations that have Zero Data Retention enabled or the HIPAA configuration applied. With either one in place, the command is hidden.